**Pro plan. Told I need "Code execution and file creation" on for skills. Can't find it.**

Open **Settings > Capabilities** in Claude (claude.ai/settings/capabilities). On the Free, Pro, Max, and Ultra plans, that's where you turn it on yourself. If nothing there carries that exact label, look for **Create and edit files**, which is another name the same setting can have. Skills, the directories of instructions, scripts, and resources that Claude loads for particular tasks, need it because they run in Claude's code sandbox. Team and Enterprise plans work differently: there the capability has to be on for the organization, and an Owner turns it on.